**Glossary of MCP terms for self-hosted Claude Managed Agents**

Each entry below names something an administrator meets when agents use Model Context Protocol (MCP) servers, which supply tools for working in other systems.

**`mcp.allowed_hostnames`.** The allowlist in the settings file. A new server has nothing in it, and an MCP host that is absent from the list is never contacted.

**Exact match.** The rule for allowlist entries. `mcp.example.com` permits that one name, and a subdomain of it needs an entry of its own.

**Port-qualified entry.** An entry written like `mcp.example.com:443`. Use this form when the host runs other services. A bare hostname leaves every port on that host open as a target for anyone who can save an agent.

**`mcp.private_hostnames`.** A second list, for names that resolve to an address in `10.0.0.0/8`, `172.16.0.0/12`, or `192.168.0.0/16`. A name placed here carries no port and must also be in `mcp.allowed_hostnames`. The change is applied afterward. Reserve this list for names whose DNS records you control, since the holder of those records can steer your server toward other private addresses in your network.

**`mcp_oauth`.** The vault credential that holds the tokens of an MCP server that uses OAuth.

**Encrypted storage.** An encryption key or a secret manager. A server with neither refuses an `mcp_oauth` credential. The Kubernetes and Docker Compose installs set the encryption key.

**Token endpoint.** The place your server goes to refresh an OAuth access token. Its exact hostname belongs in `mcp.allowed_hostnames`. If it's left out, refreshing is impossible, and the agent's access ends when the current token expires.